**Question:** I figured that ticking `read:analytics` on a Claude Enterprise admin key is what turns analytics on. Is that how it works?

**Answer:** The order runs the other way. Your organization first gets access to the Claude Enterprise Analytics API, and only then do you create an Enterprise Admin API key with the `read:analytics` scope.

Compliance API scopes follow the same pattern: enable the Compliance API before you create a key that needs them. A key meant to carry both kinds of scope needs both steps done in advance.

Check the role of whoever creates the key, too. A primary owner can select any scope, including `read:analytics`, while an organization owner can select only Compliance API scopes, on a key for their own organization.